A general counsel, Priyanka, has a board meeting coming and wants a single document showing what a new AI rule demands now, what can wait, what is already covered, and what the company has chosen to live with.

That matches the output of the reg-gap-analysis skill, from the ai-governance-legal plugin in Anthropic's claude-for-legal repository. After comparing the regulation's requirements with the company's current practice and prioritizing the gaps, the skill has Claude produce a remediation plan in four groups: must-do, should-do, already compliant, and accepted gaps. The plan carries owners and deadlines.

The last instruction is to save the plan as a dated markdown document for the file, so Priyanka's team keeps a record of when the analysis was made. The plugin treats every output as a draft that a lawyer reviews, verifies and decides on.